**All my API tokens are exported in my shell profile, and I use one personal token for several MCP servers. Problem?**

Yes, on both counts. A locally launched Model Context Protocol (MCP) server may inherit the environment of whatever launched it, so globally exported tokens are potentially readable by every server you run. Each local MCP server should get only its own narrowly scoped credentials, passed through the per-server environment configuration in your client's config file. Nothing should be inherited from your shell, and nothing reused across servers. A fine-grained access token limited to one repository is an example of narrow scope. For long-lived secrets, prefer your operating system's secret store over plaintext config where your client supports referencing it.